**Checklist: comparing a Bedrock session delete request with a reference call**

When a request to Delete Session (Amazon Bedrock), the Claude API beta endpoint that permanently deletes a Managed Agents session, does not look right, compare it piece by piece with this reference curl call:

```bash
curl https://bedrock.$AWS_REGION.amazonaws.com/anthropic/v1/sessions/$SESSION_ID \
    -X DELETE \
    -H 'anthropic-version: 2026-10-21' \
    -H 'anthropic-beta: managed-agents-2026-04-01' \
    --aws-sigv4 "aws:amz:$AWS_REGION:bedrock" \
    --user "$AWS_ACCESS_KEY_ID:$AWS_SECRET_ACCESS_KEY" \
    -H "x-amz-security-token: $AWS_SESSION_TOKEN"
```

**Method and path.** The route is `DELETE /anthropic/v1/sessions/{session_id}`. Check that `-X DELETE` is present and that the path begins with `/anthropic/v1/`.

**Session identifier.** The last path segment fills `session_id`, the endpoint's only path parameter. It is a string that uniquely identifies the session to delete, so an empty or mistyped `$SESSION_ID` will not name the session you meant.

**Host.** The reference call goes to `bedrock.$AWS_REGION.amazonaws.com`, with the AWS region inside the hostname.

**Signing.** Authentication uses AWS SigV4 through three pieces: `--aws-sigv4 "aws:amz:$AWS_REGION:bedrock"`, `--user "$AWS_ACCESS_KEY_ID:$AWS_SECRET_ACCESS_KEY"`, and the header `x-amz-security-token: $AWS_SESSION_TOKEN`. The same `$AWS_REGION` variable appears in both the hostname and the `--aws-sigv4` string.

**Anthropic headers.** Both `anthropic-version` (a string) and `anthropic-beta` (an array of AnthropicBeta values) are optional for this endpoint. The reference call includes them anyway, with the values `2026-10-21` and `managed-agents-2026-04-01` respectively, so check the spelling of those values if you send them.